Customer verification and engagement scoping are two controls that the Anthropic Cyber Defender Program Requirements (version 1.0, effective November 16, 2026) impose at all times on Managed Services. Verification means confirming the identity and legitimacy of each approved End Customer and holding written client authorization for the in-scope systems before any engagement. Scoping means that each engagement documents the Approved End Customer, the authorized scope and the dates, with that record available to Anthropic on request. Model use outside a registered engagement, or for explicit internal security efforts, is treated as out-of-scope traffic.